# How to reproduce a missing skill hook in Claude Code with debug logging

Use this procedure when hooks from a skill's frontmatter failed to fire after the skill was invoked and you suspect the skill hook limit.

**Narrow it down in the failing session.** Run `/hooks` there first. An empty result for this skill points to a plugin-only lock set by an administrator or to the hook limit, and both leave the skill running with none of its frontmatter hooks. Frontmatter that didn't parse is the thing to check if neither applies.

**Know what is being counted.** The limit exists in Claude Code v2.1.304 or later. Within a session, the skills from a single source (the project, the personal skills folder, or one plugin) get at most 1,024 hooks and 16,384 characters of matchers, and a matcher counts again for every hook under it.

**Replay the session.**

1. Note which skills the failing session used and in what sequence. Include the ones Claude invoked on its own.
2. Open a new session with logging enabled. From a shell, run `claude --debug`. In the Desktop app, open a new local session and type `/debug` before anything else.
3. Invoke those skills again in that sequence. Order matters because the hook count and the matcher total both grow one skill at a time.
4. Where a skill can't be typed as a command, ask Claude to invoke it.
5. Search the debug log for this text:

```text
registers none of its hooks
```

A line containing it identifies the skill that exceeded the limit. From there, reduce hooks or shorten matchers among that source's skills and start a new session.